A negotiation email is one follow-up that Claude can write after redlining a contract, turning the marked-up edits into a negotiation strategy. An example prompt:

```
Based on the edits, create a negotiation email that's collaborative but clear about our requirements. Prioritize the edits by what matters most, explain why we need each change, and suggest compromise language where we have flexibility.
```

The prompt asks Claude to rank the changes, justify each one, and offer fallback wording on the points where the user can give ground.